Some contract terms are ordinary in the market and still differ from what an organization wants. They miss the standard position in its negotiation playbook without leaving the range that can be bargained over, so they call for attention and probably negotiation rather than escalation. In the Legal plugin of Anthropic's knowledge-work-plugins repository, the `/review-contract` skill labels a clause of this kind YELLOW, with the action word Negotiate.